Whenever a thread turns heated in the Model Context Protocol (MCP) Discord, Nkechi is the one who calms it down. She has no official standing and little interest in writing code, but she would like to do this work properly.

The matching role is Community Moderator, defined in SEP-2148, MCP Contributor Ladder (created 2026-01-15, status Final and kept as a historical record). It is a dedicated community role focused on moderation and Code of Conduct enforcement rather than technical contribution. To qualify, Nkechi needs at least Member status on the ladder, demonstrated good judgment and composure in community interactions, an understanding of the MCP Code of Conduct and community guidelines, and the ability to handle sensitive situations with discretion and fairness. She also needs sponsorship from a Core Maintainer or a Lead Maintainer. She may nominate herself, but that sponsorship is still required.